At a university, Professor Okafor reports two oddities in Claude this term: one involving course projects and one involving charts inside conversations. The campus administrator, Ben, suspects a colleague adjusted organization settings over the break.

Ben can confirm through the Compliance API. `GET /v1/compliance/activities` returns `ClaudeOrganizationSettingsUpdated` activities, and each one's `updates` array names the settings that changed. A change to the LTI course projects setting is recorded with `type` `"lti_course_projects_enabled"`, and a change to the inline visualizations setting is recorded with `type` `"inline_visualizations_enabled"`. Both updates include an optional `previous_value` and an optional `current_value`, each either a boolean or null. Finding either identifier tells Ben that the setting was changed and, where the fields are filled, what it moved from and to.